The Common Room watchlist skill rates the fit of a champion who moved to a new company as Strong, Possible or Poor. It judges fit against the company context, meaning what the user's company sells and its ICP (who it sells to), and against the seniority of the champion's new title. The skill also tells Claude to name the fields that decided the rating.